**My latest numbers live in Looker and Delighted. Don't I have to export them to a file before Claude can put them in a deck?**

An export isn't necessary if you use Claude in Chrome alongside Claude Cowork. Name the dashboards in your prompt, and Claude opens them in new browser tabs and pulls the current numbers directly from them. In Claude Academy's board-deck example, Claude read revenue of $4.6M from the Looker dashboard and an NPS of 47 from Delighted this way. Claude in Chrome is a requirement for those dashboard checks, so set it up before you run a prompt that asks for them. Slack and Google Drive take a different route: you link those through connectors.